A `server_tool_use` block named `"web_fetch"` records Claude's fetch request in a Messages API response, with the address in `input.url`. A `web_fetch_tool_result` block follows, and its `tool_use_id` equals the first block's `id`. The result's `content` has type `web_fetch_result` and holds `url`, a `document` block and `retrieved_at`. For a text page, the document has a `title` and a `source` of type `text`.

```json
{
  "type": "web_fetch_tool_result",
  "tool_use_id": "srvtoolu_01234567890abcdef",
  "content": {
    "type": "web_fetch_result",
    "url": "https://example.com/article",
    "content": {
      "type": "document",
      "source": {
        "type": "text",
        "media_type": "text/plain",
        "data": "Full text content of the article..."
      },
      "title": "Article Title",
      "citations": { "enabled": true }
    },
    "retrieved_at": "2025-08-25T10:30:00Z"
  }
}
```